**Planning cost and capacity from a 4-series model to Claude Sonnet 5.6**

About 30 percent more tokens come from the same text on Claude Sonnet 5.6 than on Claude Sonnet 4, 4.5, or 4.6, though the price per token is lower. Migrations from those models, and from Claude Haiku 4.5, should allow for higher text and image token counts and revise image coordinate rescaling code. Callers on Claude Models on Google Cloud (Google managed) need to move off regional endpoints. Anyone with a commitment plans capacity without Priority Tier.